**Reading a `bound to a different conversation` failure**

`bound to a different conversation` is a message with which Claude Fable 5.1 requests can fail. The pattern that addresses it is an append-only conversation history: add new entries at the end of `messages` and leave earlier turns unchanged. The same rule applies to any harness that edits previous turns between requests, because deleting or rewriting an earlier entry invalidates the thinking blocks that came after it.